**Q: I always set session cookies to SameSite=Strict. Any reason that would hurt sign-up from a Claude connector?**

It can. In the beta flow where a person clicks **Continue with Claude** while adding your connector, a `SameSite=Strict` session cookie is one reason Claude's request is gone by the time the person returns to your server. Change that cookie's attribute to:

```
SameSite=Lax
```

A second cause has the same symptom. If your server resets the session at login, the request stored in the old session disappears with it, so carry the request over to the new session. Check for both, then rerun the flow from your connector's test page on claude.ai.